A commercial bakery's developer hopes Claude can check on the oven monitoring system, which sits on the plant's private network, serves its dashboard over HTTPS on port 9443 and takes maintenance logins over SSH. An allow entry in the Claude Tag API (beta, Claude Enterprise organizations only) is the kind of domain entry that lets requests through, but in an environment that Anthropic hosts it can't grant any of the three.

There, an allow entry can't give Claude access to a private network address, to a non-HTTP protocol such as SSH, or to HTTPS on a port other than 443. The `ports` field accepts numbers from 1 to 65,535, so `9443` is within its range, yet listing it doesn't open the dashboard. An allow entry becomes useful once the readings are served over HTTPS on port 443 from an address that isn't private.